**Q: My understanding is that Claude Code's self-hosted runners now drop a connection after most server errors, but that 501 and 529 are left out. Have I got that right?**

A: Yes. Claude Code 2.1.317 changed recovery after a 5xx response other than 501 or 529. After such an error, a runner's next poll opens a new connection instead of reusing the one that failed, and a runner session likewise opens new connections. The release also covers connections that stop answering: after a heartbeat gets no answer, a self-hosted runner session opens new connections instead of trying each idle one in turn.